**How to start calling Claude Mythos 5.1 on your platform**

1. **Get verified.** Find the Anthropic verification program that covers your use case, for example the Cyber Verification Program, and apply to it. Only verified organizations can use Claude Mythos 5.1.

2. **Choose the model ID for your platform.** The model ID is the string that identifies the model in a request. Four platforms use the plain form, and the two Amazon Bedrock options each add a prefix.

| Platform | Model ID |
| :--- | :--- |
| Claude API | `claude-mythos-5-1` |
| Microsoft Foundry | `claude-mythos-5-1` |
| Claude Models on Google Cloud (Google managed) | `claude-mythos-5-1` |
| Claude Models on Google Cloud (Anthropic managed) | `claude-mythos-5-1` |
| Amazon Bedrock | `anthropic.claude-mythos-5-1` |
| Amazon Bedrock (bedrock-runtime) | `global.anthropic.claude-mythos-5-1` |

3. **Check your inputs and outputs.** Claude Mythos 5.1 takes text and images and returns text. Its context window holds 1M tokens, and a response on the synchronous Messages API can run to 128K tokens.

4. **Account for thinking.** Claude Mythos 5.1 runs with adaptive thinking, in which the model decides how much to think, and this mode is always on. The effort parameter steers it. A Claude API request that leaves effort unset gets the default, `high`.

Teams that deploy on both Google Cloud offerings can share one model ID value. Teams that use both Amazon Bedrock options need two values, since only bedrock-runtime takes the `global.` prefix.